A chess-coaching app on Claude Haiku 5.5 follows a student through a long game review. Each request carries the earlier replies, including the model's reasoning, and the code rewrites the standing instructions whenever the student's rating changes.

The reasoning arrives in thinking blocks. An application that sends those blocks back to Claude Sonnet 5.6 must keep three things unchanged: the earlier turns, the system prompt, and the tools. The mid-review rewrite of the system prompt therefore has to go. This rule holds for every starting model.

The upgrade may itself call for a revised prompt or new tool definitions. For code coming from Claude Sonnet 5.5 or Claude Haiku 5.5, any migration step that changes the system prompt or tools is applied in new conversations. The coaching app uses the revised setup when a student opens a fresh review.